Aiko, a platform engineer, is moving a research chat to a runtime that is not Node. She asks how early her secrets have to be available to the code.

They must be there before any imports run. In the Chat SDK × Claude Managed Agents quickstart in anthropics/claude-quickstarts, the Anthropic client reads `process.env` at module scope in `src/managed-agents.ts`. Module scope means that the read happens when the file is imported, not later when a request is handled.

This is a requirement on the deployment host: the secrets have to be in `process.env` by import time. On non-Node runtimes such as Aiko's, the way to meet it is to enable the platform's Node-compat env shim. The values to configure are `ANTHROPIC_API_KEY`, `CLAUDE_AGENT_ID` and `CLAUDE_ENVIRONMENT_ID`.